**The proxy check passed after my Docker Compose edit to the Claude Enterprise MCP tunnel. What comes next?**

Two things remain. First, read the tunnel client's log:

```bash
docker compose logs tunnel-client
```

This check has two halves, and both must hold: `relay authenticated` is present, and no `at capacity` line appears. If either half fails, find the cause among the tunnel client errors before you call the change done.

Second, test the tunnel with a tool call. That test follows a change on any platform, whether Helm, Argo CD, `kubectl apply` or Docker Compose. The exception is a change that you applied as part of another procedure's steps, where this tool call test isn't required.